`running scripts is disabled on this system` is a PowerShell `SecurityError` that can stop Claude Code from being installed or run through npm on Windows. During an npm install it names `npm.ps1`:

```text
npm : File C:\Program Files\nodejs\npm.ps1 cannot be loaded because running scripts is disabled on this system.
```

When `claude` is run after an npm install, the same error names `claude.ps1`. In both cases the cause is PowerShell's execution policy, which is blocking the `.ps1` launcher scripts that npm creates for its commands.